**Q: Session creation in Claude Managed Agents checked my mounts without complaint. It must have started the sandbox to do that, right?**

No, those are separate things. Creating a session, which is one run of your agent, resolves the session's resources. That is the reason a bad mount shows up at this point, before any tokens are used. The creation step does not by itself provision the sandbox, meaning the container where the agent's tools execute.

Read a successful `sessions.create()` as "the resources resolved," and don't treat it as proof that a container is running. From there, continue with the normal start sequence: open the event stream, then send the kickoff event, either `user.define_outcome` or `user.message`.